Upload and list share one namespace in the Anthropic Java SDK, but the download of a Managed Agents session file uses another. After finding an entry through `client.beta().files().list(...)`, drop the `beta()` segment to fetch it. Open the response in try-with-resources, then copy its `body()` into the output folder with `Files.copy` and the `REPLACE_EXISTING` option. The call that retrieves the file is `client.files().download(entry.id())`.

```java
import java.nio.file.Files;
import java.nio.file.Path;
import java.nio.file.StandardCopyOption;

var outDir = Files.createDirectories(Path.of("session_files", session.id()));
// entry comes from the session-scoped file list
try (var download = client.files().download(entry.id())) {
    Files.copy(download.body(), outDir.resolve(entry.id()), StandardCopyOption.REPLACE_EXISTING);
}
```